**Q: My Claude Code self-hosted runner prints "This runner needs up to 80s" at startup. Where does 80 come from?**

That figure is how long the runner can need after `SIGTERM` to shut its sessions down cleanly, and it's a sum:

- `--drain-wait-sec`, the wait for running turns, is 0 seconds by default.
- `--session-stop-grace-sec`, for terminating each session's process tree, is 5 seconds by default.
- `--post-session-hook-timeout-sec`, for the `post-session` hook, is 60 seconds by default.
- A fixed 15 seconds of headroom is always added.

At defaults, 0 + 5 + 60 + 15 equals 80. Setting `--push-outcome-on-release` adds 30 more seconds, which makes 110 when the other values stay at their defaults. These flags belong to runners in self-hosted environments, a public beta on Team and Enterprise plans.